**Run, grade, count**

A CI job that evaluates Claude Code has to feed it each stored prompt with no person present, save the result, grade it, and tally the failures. For an eval file held in `$eval`, the run and the grading take two commands:

```bash
claude -p "$(jq -r '.prompt' $eval)" \
  --allowedTools "Read,Edit,Bash(make test)" \
  --output-format json > /tmp/result.json
/tmp/evals/check.sh "$eval" /tmp/result.json
```

A failed eval adds one to a counter through `failed=$((failed + 1))`. This is the core of the example eval loop from Claude Academy's AI-native SDLC playbook, built on `claude -p`.